A new hire on a university research computing team is asked to find the secret token for the group's private-network link to Anthropic. She reads through everything Terraform has stored about the link and finds its ID, hostname, name and timestamps, but no token.

Nothing is missing by mistake. The link is an MCP tunnel, which lets Anthropic reach MCP servers inside a private network, and her team reads it through the `anthropic_beta_tunnel` data source of the Anthropic Terraform provider. That data source's read-only attributes are `archived_at`, `created_at`, `display_name`, `domain` and `id`. The tunnel's token is not an attribute, so Terraform does not store it, and no reference to the data source can return it. She has to get the token from the Console or from the API.